**Q: I've got a temperature tool working in the Claude Agent SDK and want to add a rain-probability tool. I thought each tool needed its own server. Do I make a second one?**

You can keep a single server. An in-process MCP server in the Agent SDK holds as many tools as you list in its `tools` array. Define the second tool with `@tool` (Python) or `tool()` (TypeScript), then rebuild the server with both tools in the array.

```python
weather_server = create_sdk_mcp_server(
    name="weather",
    version="1.0.0",
    tools=[get_temperature, get_precipitation_chance],
)
```

```typescript
const weatherServer = createSdkMcpServer({
  name: "weather",
  version: "1.0.0",
  tools: [getTemperature, getPrecipitationChance]
});
```

To pre-approve the new tool's calls, cover it in `allowedTools` as well.